`id_token missing email claim` in the Claude apps gateway log is fixed by having the identity provider (IdP) emit `email` in the id_token. In Okta, add `email` to a custom authorization server's ID-token claims. In Entra, add `email` as an optional claim on the app registration. In PingFederate, enable an OpenID Connect Policy that emits `email`. Some IdPs, such as the Okta org authorization server, serve `email` from the userinfo endpoint but won't include it in the id_token, and for those set `oidc.userinfo_fallback: true`.